A developer of a trivia game runs his own Japanese question set through Claude Opus 5.6 and wants to compare the outcome with Anthropic's published multilingual figures. First he needs to know the conditions under which those figures were produced.

Anthropic's Global-MMLU scores for Claude Fable 5.2, Claude Opus 5.6, Claude Sonnet 5.6 and Claude Haiku 5.5 share one setup. Global-MMLU is a 42-language extension of the MMLU test set, and each score is a percentage of the model's English score. All runs use adaptive thinking at the `max` effort level. Questions that safety classifiers blocked, or that went unanswered, are left out, and for any one score these exclusions amount to at most 1.7 percent of the questions.

If his game uses a different effort level, his conditions differ from the published ones, and his own tests describe his setup.